`client.init` is the entry point for customizing Component View, the npm-based view of the Zoom Meeting SDK for Web. Options are passed in a `customize` object:

```js
client.init({ customize: { ... } })
```

Among those options, the Component View UI customization reference in the partner-built Zoom plugin for Claude calls `customize.meetingInfo` the most common. That option controls what shows in "meeting info" surfaces.